# Questions and answers: what a Ruby SDK stream exposes

*Which event carries Claude's thinking?*

In the streaming helpers of the Anthropic Ruby SDK, it is `Anthropic::Streaming::ThinkingEvent`. The event has two readers: `thinking` returns a String, and `snapshot` returns the thinking accumulated so far.

*Where does a `signature_delta` event surface?*

It surfaces as `Anthropic::Streaming::SignatureEvent`, whose `signature` reader holds the signature from that event.

*Can the same stream show a tool's input?*

Yes, when the request to `client.messages.stream` includes `tools:`. A tool is a class that inherits from `Anthropic::BaseTool`, states its purpose with `doc`, implements `call`, and must point to an `Anthropic::BaseModel` schema through `input_schema`.

```ruby
class GetWeatherInput < Anthropic::BaseModel
  required :location, String, doc: "The city and state, e.g. San Francisco, CA"
end

class GetWeather < Anthropic::BaseTool
  doc "Get the current weather in a given location"
  input_schema GetWeatherInput

  def call(input) = ...
end

stream = client.messages.stream(
  model: "claude-sonnet-5-6",
  max_tokens: 1024,
  tools: [GetWeather.new],
  messages: [{role: :user, content: "What's the weather in Denver?"}]
)

stream.each do |event|
  case event
  in Anthropic::Streaming::InputJsonEvent
    puts(event.partial_json)
    puts(event.snapshot)
  else
  end
end
```

*How do the two printed values differ?*

`partial_json` is the increment that just arrived. `snapshot` is all of the JSON received up to that event.

*How is the parsed call obtained?*

Filter the content of the accumulated message: `stream.accumulated_message.content.grep(Anthropic::ToolUseBlock)`.

*Which events have a `snapshot`, among those covered here?*

| Event | Own value | `snapshot` |
|---|---|---|
| `ThinkingEvent` | `thinking` | accumulated thinking |
| `InputJsonEvent` | `partial_json` | full JSON so far |

For `SignatureEvent`, the value to read is `signature`.